**Finding DataRobot skills for AI/ML work in Claude**

Someone who trains models, deploys them, runs predictions or engineers features on DataRobot can look to the Claude marketplace for skills aimed at that work. One plugin there spans those tasks along with monitoring, explainability, data preparation, App Framework CI/CD and external agent monitoring. Its name is DataRobot Agent Skills, and its marketplace address is claude.com/marketplace/plugins/datarobot-agent-skills.